A description, a parameter list and an implementation are what the beta tool runner in the Claude API's Ruby SDK needs from each tool. In Ruby they are written inside one class: a `doc "..."` line, an `input_schema` line pointing to an input class, and a `call` method. Translating this into JSON schema is the SDK's job. The class inherits from `Anthropic::BaseTool`.

```ruby
class GetWeatherInput < Anthropic::BaseModel
  required :location, String, doc: "The city and state, e.g. San Francisco, CA"
end

class GetWeather < Anthropic::BaseTool
  doc "Get the current weather in a given location"
  input_schema GetWeatherInput

  def call(input)
    JSON.generate({temperature: "20°C", condition: "Sunny"})
  end
end
```